**No `BetaAutoResumeMiddleware` in the Java or C# SDK?**

*I saw that class in a Python snippet for Resumable Messages, but our backend is Java with some C#. Is automatic resuming missing there?*

It's there under different names. Each Anthropic SDK names its automatic-resume helper for Resumable Messages (beta) in its own way:

| Language | Helper |
|---|---|
| Java | `BetaAutoResumeInterceptor` |
| C# | `BetaAutoResumeHandler` |
| Python | `BetaAutoResumeMiddleware` |
| TypeScript | `betaAutoResumeMiddleware()` |
| Go | `betaresumption.WithResumes()` |
| Rust | `beta_max_resumes()` |

You pass the helper when you create the client, along with a limit on how many resuming requests each turn may use. The SDK then continues paused turns for you on requests made through the beta messages interface.